**Writing an order assertion that holds**

A shipyard's developer adds a test to a tool that snapshots drawings attached to claude.ai projects. The test asserts that timestamps strictly increase down each list. It fails on two drawings that share a timestamp, and fails badly on one team's project.

The Compliance API for Claude Enterprise defines these orders. List projects returns projects by creation date, ascending. List project attachments returns entries by `created_at`, ascending, and uses `id` to break ties, so equal timestamps are expected and the test should allow them.

The team with the bigger failure uses the new projects experience, in which Claude runs the work in remote sessions. Attachments of such a project are sorted by file path, and `created_at` doesn't set the order. If the snapshots need one order everywhere, the tool should fetch all pages and sort them itself.